**Q: New Claude Code sessions on my machine open in auto mode, but I switched one conversation to Manual on purpose. Will resuming it flip it back to auto?**

That depends on where your starting mode comes from. If a new session would begin in auto mode because of Claude Code's built-in default, a session that ended in Manual stays in Manual when you resume it from the terminal.

If instead a `defaultMode` from a settings file takes effect, that setting wins, and Claude Code starts the resumed session in that mode.

This applies to terminal resumes without `-p`: `claude --continue`, `claude --resume <session-id>`, or `claude --resume <name>` when the name matches one session. You can also override the result with `--permission-mode`.